**Never done this before. My Claude Managed Agents agent declares a custom tool. Does my implementation have to build a result event itself?**

With the Python session tool runner it doesn't. Your function returns the result, and the runner sends it to the session. Three things make a valid implementation: it is an `async def` function, it sits under the `@beta_async_tool` decorator, and its name is the name that the custom tool has on the agent. For a tool declared as `run_tests` with a `test_path` string input:

```python
from anthropic import beta_async_tool

@beta_async_tool
async def run_tests(test_path: str) -> str:
    return "All 42 tests passed."
```

Pass it as `tools=[run_tests]` to `client.beta.sessions.events.tool_runner`. The function must not block, so hand blocking work to `asyncio.to_thread`. Use the latest SDK, as an older runner can run a denied call.